**Q: Claude Tag is running several things for me and the questions are piling up. Fix?**

A: Ask Claude for two changes: group its questions, and bring each decision together with what it recommends. When Claude Tag runs ongoing work, your attention becomes the limit, so the way questions reach you matters. You can set the rhythm in the message where you hand over the work. One example of such an instruction reads: "Bring me anything about scope, timeline, or a real trade-off, grouped twice a week." Add a request that each item arrive with Claude's recommendation, so that you have a proposal to respond to when you decide.